Tagging a Claude project through the beta Admin API requires its `claude_proj_` ID, which differs from the ID in the project's URL. An Enterprise organization using project tags finds these IDs by turning on the Analytics API, adding `read:analytics` to its key, and querying a date at least one day in the past:

```
GET /v1/organizations/analytics/apps/chat/projects?date=YYYY-MM-DD
```

A project with no chat activity on the chosen date won't be returned by this call.